Set Connector Request Block, an endpoint in Anthropic's beta organization API, blocks one directory connector for the organization. It works whether or not any member asked for that connector, so a member's request is not a precondition for setting the block. The connector to block is given by `directory_connector_id` in the path, and the method is POST:

```
POST /v1/organizations/connector_request_blocks/{directory_connector_id}
```